**When I'm out walking I often spot a plant or sign I want Claude to look at, but unlocking and finding the app is slow. Is there a faster route on iPhone?**

Yes. Claude for iOS has a control called "Analyze Photo with Claude", available on iOS 18 and above, that quickly sends images to Claude for analysis. You can place it in Control Center or on your Lock Screen. The Lock Screen placement suits your case best: once the control is added there, you can access it without unlocking your device or opening the Claude app first.